**Letting coworkers see a page behind a sign-in**

You may want a page that Claude Code published to claude.ai, known as an artifact, to reach a few named coworkers or your whole organization without going on a public link. Team and Enterprise plans support both audiences. The people you include view it by signing in to claude.ai with membership in your organization. This way of granting access is sharing within your organization.